**Q: I assumed uninstalling a Claude Code plugin leaves its saved data alone. Is that right?**

Not by default. When you uninstall the only remaining installation of a plugin, Claude Code deletes that plugin's persistent data directory as well. To hold on to it, use the `--keep-data` option of `claude plugin uninstall`, alongside the `--scope` the plugin was installed at:

```bash
claude plugin uninstall <plugin> --keep-data
```

`--keep-data` is one of several cases in which the directory survives. Don't confuse the persistent data directory with the plugin's cached files under `~/.claude/plugins/cache/`: those remain on disk after an uninstall, for at least 14 days.